**Covering developers who code in the Claude Desktop app**

Half of Lucas's mobile team skips the terminal and works in the Code tab of the Claude Desktop app. As their administrator, he has already placed telemetry variables in managed settings, and he is unsure whether these colleagues will appear in his usage reports.

Code tab sessions in the Claude Desktop app do read managed OpenTelemetry settings, such as `CLAUDE_CODE_ENABLE_TELEMETRY` and `OTEL_EXPORTER_OTLP_ENDPOINT` in the `env` block. They read them from the sources that reach each kind of Desktop session. Lucas should therefore confirm which kinds of Desktop session his team runs and make sure the managed settings are delivered through a source that reaches them.

To test a setup that exports metrics, he can start a Code tab session and check his backend for `claude_code.session.count`, the metric Claude Code emits when a session starts.